The Claude adoption roadmap is a part of Anthropic's guide "Claude for the financial industry." It says that most successful Claude rollouts follow a three-step sequence. First the team lays the foundation for a pilot program, then it runs the pilot, and finally it scales out to the rest of the organization. The roadmap labels these Phase 1 (Lay the foundation), Phase 2 (Pilot) and Phase 3 (Scale), and notes that Anthropic's recommended adoption playbook maps out the same three phases.